A plugin delete in the Plugins API, `DELETE /v1/organizations/plugins/{plugin_id}`, has an extra step when the plugin sits in the library marketplace, which an organization's first upload creates: the plugin's skills have to be withdrawn from claude.ai first. In a Claude Enterprise organization that uses a customer-managed encryption key, that withdrawal needs the key. If the key is unavailable, the delete can come back as `400 cmek_key_disabled`, in which case the plugin is not deleted. A `503` response can also occur.